`client.files()` is the namespace that downloads a Managed Agents session file in the Anthropic Java SDK, even though the listing that finds the file runs through `client.beta().files()`. Its `download(entry.id())` result is opened in a try-with-resources block, and `download.body()` is copied to disk. The target name is the file ID. Avoid `entry.filename()` for that purpose, since the agent or the uploader picked that name.

```java
var outDir = Files.createDirectories(Path.of("session_files", session.id()));
// entry comes from the session-scoped client.beta().files().list(...)
try (var download = client.files().download(entry.id())) {
    Files.copy(download.body(), outDir.resolve(entry.id()), StandardCopyOption.REPLACE_EXISTING);
}
```